An ordinary `gcp_service_account_key` credential in a Claude Tag Bundle can refuse API updates even though the Claude Tag API is able to add that type. One explanation to check in claude.ai is whether Claude can use the credential at all. If it hasn't been enabled there, or it's still waiting for approval, Claude can't use it. The API (beta, available to Claude Enterprise organizations only) then returns it with `read_only` as `true`, meaning that it can be read through the API but not updated or deleted.